An event coordinator thinks of tasks at odd moments. A correction to one document occurs to him at ten, a new request at eleven, and he does not want to decide each time which conversation it belongs in or repeat what he already settled.

A redesigned Claude project, announced in beta for Team and Enterprise plans on November 30, 2026, handles that sorting. He sends each ask or fix as it comes to him, and Claude places each one in its own thread, a separate strand of work inside the project, and runs the threads in parallel. His earlier decisions carry forward because new work builds on what the project already knows. What is finished and what is waiting on him both show up in one place.